**`verify_prompts` and `verdicts`: the second wave**

`verify_prompts` holds one verification prompt per first-wave result in Anthropic's Python orchestration mode example for the Claude API (`claude-opus-5-6`). It is built after all subagents have finished:

```python
results = list(pool.map(run_one, subtasks))
verify_prompts = [
    verify_prompt_for(task, result) for task, result in zip(subtasks, results)
]
verdicts = list(pool.map(run_one, verify_prompts))
```

Verifiers reuse the thread pool and `run_one`, which checks a local journal of earlier results before starting a subagent. The orchestrator gets each `[agent N: task]` block with its `[verify N]` block right below, counting from 1. Confirmed and refuted results are both returned. The extra wave adds to the tokens a fan-out consumes.